The example relatedness text in the clinical-trial-protocol skill's NIH/FDA protocol template (Anthropic's anthropics/healthcare repository) assigns the causality assessment to the clinician who examines and evaluates the participant. That clinician judges each adverse event's relationship to the study intervention from the temporal relationship and clinical judgment. The degree of certainty about causality is then graded with one of two alternative sets of categories: Related and Not Related, or Definitely Related, Probably Related, Potentially Related, Unlikely to be related and Not Related.